Midway through a launch rehearsal, a mobile banking app's QA team saw Claude's session in their Slack channel end. Minutes earlier, a merged commit had changed what Claude does when outside testers are present as Slack guests, and the pipeline applied it.

That setting is the Claude Tag guest policy, and changing it on a channel can end Claude's running sessions there. Changing it on a workspace can end sessions in the channels that inherit it. A sync through the Claude Tag API (beta, Claude Enterprise organizations only) can include an update like this Python one, which uses the Enterprise Admin API key in `ANTHROPIC_API_KEY`:

```python
import anthropic

client = anthropic.Anthropic()

client.beta.organization.claude_tag.slack_workspaces.update(
    "slws_011CZkZnWa7xPc3uJfZe5LgT",
    settings={"guest_policy": {"type": "restrict"}},
)
```

Before each sync, inspect the pending changes for any `guest_policy` difference, and decide whether sessions in those channels can end at that moment.